# The life of an MCP tunnel, from creation to archive

An MCP tunnel lets Claude Managed Agents sessions and Messages API requests reach MCP servers inside a private network. The tunnel carries traffic to those servers; it does not host them. On Claude Platform the feature is in research preview and requires an access request.

**Creation.** A tunnel begins as an entry in the Claude Console, with a required name and an automatically assigned domain of the form `abcd1234.tunnel.anthropic.com`. It belongs to whichever workspace was selected when it was created. That scoping matters at the other end of its life too: archiving starts with selecting that same workspace in the sidebar's workspace picker.

**Deployment.** The Console entry moves no traffic by itself. The tunnel stack, the software that runs inside the network and dials in with the tunnel token, has to be running. On a Kubernetes cluster, the stack is installed with the Anthropic Helm chart; Docker Compose runs it on a single host.

**Service.** To accept connections, the tunnel needs at least one active CA certificate, which Anthropic uses to verify inner TLS to the proxy. A tunnel holds up to two active certificates, so a certificate can be rotated without downtime.

**Archive.** The final stage is one-way. From the moment a tunnel is archived it accepts no connections, and the action can't be reversed.

**Afterward.** The entry does not vanish from the Console. Filtering the list on the **MCP tunnels** page by **Archived** or by **All** still shows archived tunnels.